Dozens of regional groups, with names like `store-01` and `store-02`, fill the directory of a garden-centre chain. The developer of its planting-advice agent doesn't want to list each one to grant access on the self-hosted Claude Managed Agents server.

Patterns in `roles` solve this. That field of an `auth.issuers` entry (an OpenID Connect issuer whose tokens the server accepts) is a list of `group` and `role` pairs. A group matches exactly or as a pattern, where `*` stands for any run of characters and `?` for one character. The role is `admin`, `developer`, or `user`.

```yaml
auth:
  issuers:
    - name: staff
      issuer_url: https://login.example.com
      audiences: [planting-advice]
      roles:
        - group: "store-??"
          role: user
        - group: "eng-*"
          role: developer
        - group: platform-owners
          role: admin
```

When several pairs match, the highest role wins. Someone in both `store-07` and `platform-owners` is an `admin`.